**Doppel's self-healing loop moved off Opus at some point, correct?**

Correct. According to Anthropic's case study, Doppel ran its self-healing loop, the process that diagnoses phishing detection failures and proposes fixes, on Claude Opus and then moved it to Claude Fable in November. Victor Luo, a Machine Learning Engineer at Doppel, described why the company uses Claude there: "Claude is a strong fit for the work that requires deep reasoning and cybersecurity judgment." He explained that within the loop, "that means understanding why a detection failed and turning that insight into an improvement that works."